**Q: My reading is that the Sentry triage quickstart is read-only at two levels, the OAuth grant and the agent's tools. Is that accurate?**

Yes, provided you set the grant correctly. In the Sentry triage quickstart for Claude Managed Agents, you control the first level on Sentry's approval screen: leave only **Inspect Issues & Events** and **Seer** checked, and untick **Triage Issues** and **Manage Projects & Teams**. The second level is independent of that choice. The agent allowlists just four Sentry MCP tools:

- `search_issues`
- `search_events`
- `get_sentry_resource`
- `analyze_issue_with_seer`

With those boxes set as described, the OAuth grant and the tool list are both read-only.